**Fetching a domain again after its check failed in Claude Code**

A domain whose safety check failed earlier in Claude Code gets a new check the next time Claude fetches it. Suppose a fetch of `example.com` ended with a rate-limited message: a later fetch of `example.com` sends the hostname to `api.anthropic.com` once more. This follows from how Claude Code treats the WebFetch domain safety check, the blocklist lookup that precedes a page request: a failed check is never cached.